`archive(WorkspaceArchiveParams)` on `client.beta().organization().workspaces()` archives an organization workspace. In the Anthropic Rust SDK this beta method calls `POST /v1/organizations/workspaces/{workspace_id}/archive`, and awaiting it returns a `BetaWorkspace`. The workspaces resource has no `delete` method, which makes archiving the operation for retiring a workspace.

```rust
// params is a WorkspaceArchiveParams; returns BetaWorkspace
client.beta().organization().workspaces().archive(params).await
```